A DevOps lead is writing a template that other teams will copy when they add a bot to the company's Anthropic organization. He wants to know every setting a team could choose beyond the name, and whether there is room for a note about what the bot does.

The `anthropic_service_account` resource in the Anthropic Terraform provider (public beta), which manages a non-human identity called a service account, has three optional arguments. `description` is a free-text String, which covers the note. `organization_role` is the org-level role, either "admin" or "developer", defaulting to `developer`. `deletion_protection` is a Boolean, `true` by default, that makes Terraform refuse to destroy or replace the service account. His template can show all three beside the required `name`:

```terraform
resource "anthropic_service_account" "example_service_account" {
  name                = "ci-deploy-bot"
  description         = "Deploys the web app"
  organization_role   = "developer"
  deletion_protection = true
}
```